Update preferences are a section of the profile in the Legal Builder Hub plugin, part of Anthropic's claude-for-legal repository. They cover three settings. Check cadence can be daily, weekly or on demand. The notification channel is either Slack or in-session. The third setting chooses between applying updates automatically and having the hub prompt the user first. The section can be changed with `/legal-builder-hub:customize`.